# Porting guide: rebuilding the Claude orchestration fan-out in another language

Anthropic's orchestration mode example for the Claude API, written with the Python SDK and the model `claude-opus-5-6`, splits a task into subtasks and runs each one as a subagent, a small agent loop of its own. A port to another language has four behaviors to preserve.

**1. Two limits.** `MAX_TOTAL_SUBTASKS` bounds how many prompts one fan-out will take. `MAX_CONCURRENT`, which is 10 in the Python file, bounds how many subagents are running at any moment. Parallelism is optional: the PHP port ignores `MAX_CONCURRENT` and runs its subagents one after another.

**2. Contained failures.** Give every API call a timeout. Python passes `timeout=REQUEST_TIMEOUT_SECONDS` (600), so a dropped connection costs one subagent and the run keeps moving. Catch errors around each subagent too, and hand back an error string in place of its result.

**3. Content-addressed keys.** The journal is a local JSON file of finished results, looked up by a hash of the prompt:

```python
key = hashlib.sha256(prompt.encode()).hexdigest()
cached = _load_journal().get(key)
if cached is not None:
    print(f"[journal] cache hit for {key[:12]}", file=sys.stderr)
    return cached
result = compute()
```

Only identical prompt text produces a hit. A hit prints the first 12 characters of the key to stderr and skips `compute()`, the callback that runs the subagent.

**4. A narrow lock.** None of the lines above hold the `threading.Lock`. The lock covers persistence alone:

```python
with _journal_lock:
    journal = _load_journal()
    journal[key] = result
    temp = f"{JOURNAL_PATH}.tmp"
    with open(temp, "w") as file:
        json.dump(journal, file)
    os.replace(temp, JOURNAL_PATH)
```

Keep the order: reload, add, write the temporary file, swap. `os.replace` is atomic on POSIX and Windows, so pick a rename with the same guarantee in the target language.